A sales trainer built a slide deck and a quiz with Claude and wants both in their own desktop windows on her Mac. The quiz installs, but the deck offers no such option. Later she asks Claude to click through the installed quiz to test it, and it can't.

Both results match the limits at the beta launch of Install as app, the Claude Desktop feature that installs an artifact as an app. Artifacts made from a template, such as Docs, Slides, or Sheets, can't be installed, which rules out her Slides deck. Legacy artifacts and live artifacts from Claude Cowork can't be installed either.

The second limit concerns computer use, in which Claude operates the computer. On macOS, Claude can see an installed app when it uses the computer, but it can't click or type in it.